**`apiKeyHelper` or `ANTHROPIC_AUTH_TOKEN`, no Enterprise login on the machine. HIPAA configuration applied?**

No. A Claude Code session that authenticates with `ANTHROPIC_AUTH_TOKEN` or `apiKeyHelper` on a computer with no Claude Enterprise sign-in isn't eligible for the HIPAA configuration. Claude Code still runs there, but without applying it.

The configuration takes effect only when a developer signs in with a Claude Enterprise account and Claude Code connects directly to the Claude API. Administrators who want to close off this route can use managed settings to block credentials set with `ANTHROPIC_AUTH_TOKEN` or `apiKeyHelper`. Whether your Business Associate Agreement (BAA) covers such a session is addressed in Anthropic's support article "Unified Claude Coverage for HIPAA customers."